**Q: I tapped the mic in Claude's message box expecting it to talk back, but I just got a written reply. Is something broken?**

Nothing is broken. What you used is dictation, which works like typing with your voice. Your speech is turned into text in the message box, and Claude answers in writing exactly as it would if you had typed. Dictation replaces your keyboard and leaves everything else about the conversation unchanged. You can use it on the web, on mobile and in the desktop app, and it understands many languages. If you wanted Claude to speak its replies aloud, that is a separate feature called voice mode, a spoken conversation in which both sides talk.